Knowledge-based skills, educational or reference material, and content that applies broadly fit a layout of one subject per skill in a Claude Code plugin. Subjects such as `api-design`, `error-handling` and `testing-strategies` each become a directory under `skills/`, and each directory holds a `SKILL.md`. The name for this pattern in `component-patterns.md`, from the plugin-structure skill of Anthropic's plugin-dev plugin, is topic-based organization.